**Troubleshooting: a field has no place in the Go structs**

These entries apply to the Anthropic Go SDK for the Claude API. In them, `message` stands for a response struct, for example the value that `client.Messages.New()` returns.

**Symptom: the reply contains a property, but `message` has no Go field for it.**
Undocumented response properties are reached as raw JSON strings. Look the name up among the extra fields:

```go
raw := message.JSON.ExtraFields["my_field"].Raw()
```

Replace `my_field` with the real property name. `ExtraFields` is a `map[string]respjson.Field`, so indexing gives a `respjson.Field`, and `Raw()` gives the string.

**Symptom: you are looking in `ExtraFields` for a property that the struct already has.**
That map serves properties the struct doesn't define. For a defined one, call `Raw()` on its own entry under `JSON`:

```go
rawID := message.JSON.ID.Raw()
```

**Symptom: the params struct has no field for a value you want in the request body.**
Either of two tools handles this. You can pass `option.WithJSONSet()` as a request option on the call, or you can invoke `SetExtraFields` on the params struct.

**Symptom: the value ended up in the body, but the endpoint expects it in the URL.**
`option.WithJSONSet()` targets a JSON body. An undocumented query-string parameter goes through `option.WithQuery()`, so switch to that option.